A museum's audio-guide companion answers visitors' questions as they walk from room to room. Its reasoning about the Bronze Age gallery has little use once the visitor reaches the modern art wing, yet the developer is still paying to carry it along and has started sketching code to cut it out by hand.

The Claude API has a control for this, called thinking block clearing. Thinking blocks hold Claude's reasoning, and those that stay in the context are billed as input on later turns. Clearing removes the blocks from earlier turns. It has two costs. Claude loses that reasoning, which matters if a visitor returns to an earlier exhibit and asks how a conclusion was reached. And if the guide uses prompt caching, the cache misses from the first cleared block, so the saving has to be compared with the lost cache hits.